Two teams at a furniture retailer share one organization on the Claude API. The product-description team works in its own workspace, while a central "second chance" service, owned by the platform team, resends anything that was refused using a different workspace. Every resend that carries the refusal's discount token comes back as a 400 `invalid_request_error`:

```text
fallback_credit_token: does not belong to this workspace
```

The token belongs to fallback credit, a beta feature enabled with `fallback-credit-2026-07-01`, which spares a retry on another model from paying a second time to cache the conversation. The error says that the retry and the refusal came from different workspaces. The resend has to originate in the workspace that received the refusal, here the product-description one. Amazon Bedrock and Claude Models on Google Cloud (Google managed) have no workspaces; there the token is tied to the caller identity.